**Working on while a command runs, and Chrome access, in VS Code**

VS Code users of Claude Code 2.1.287 saw two changes. The editor's own sessions are now also connected when the Claude in Chrome switch "Enabled by default" is on, though they continue to request approval before taking browser actions. And a command or sub-agent that is still running can be sent out of the foreground while you carry on, using the new "Run in background" option.